**Design note: contexts scope every Claude Code keybinding**

A shortcut in Claude Code is defined inside a context, which is the part of the interface where the binding applies. Actions are named `namespace:action`, as in `chat:submit` or `app:toggleTodos`, and each context offers its own specific actions. The contexts can be sorted into four groups.

**The conversation.** `Global` holds everywhere. `Chat` is the main input area, `Autocomplete` is the open autocomplete menu, and `HistorySearch` is the Ctrl+R mode. `Task` applies while a foreground task runs, `Transcript` is the transcript viewer, and `Scroll` covers conversation scrolling and text selection in fullscreen mode.

**Approvals.** `Confirmation` serves permission and confirmation dialogs. `PermissionPrompt` serves a permission prompt you can report as unwanted, or a `Blocked by auto mode` prompt.

**Menus, dialogs and views.** This group has `Settings`, `Tabs`, `Help`, `ThemePicker` and `Plugin`, plus `Select` for generic select and list components. `Attachments` navigates image attachments in select dialogs, `Footer` navigates the tasks, teams, diff and artifacts indicators, and `MessageSelector` picks messages in the rewind and summarize dialog. Diffs use `DiffDialog` for the viewer and `DiffPanel` for the open panel. Effort uses `ModelPicker` for the model picker's effort level and `EffortSlider` for the `/effort` slider. `Agents` is agent view, `claude agents`.

**The band above the prompt and mod panes.** Keyboard focus decides these five. `AbovePrompt` applies when the band or one of its buttons has focus, and `Pane` when a pane drawn by a mod has it. `AbovePromptInput` and `AbovePromptSelect` apply to an input field and a select respectively, in the band or in a mod's pane. `PaneField` applies to either control in a mod's pane.